`workspace_id` takes the place of `organization_id` when the Anthropic Terraform provider targets Claude Platform on AWS or Claude Models on Google Cloud (Anthropic managed). Set in the provider block, it names the workspace where the provider does its work. Create that workspace first, because it has to exist by the time `terraform plan` runs. The argument is not an access control: what your cloud credentials can reach is decided by your cloud's IAM.